Tenants of a coworking space question an assistant about their desk-rental terms. The developer wants a fixed reuse point right after the standing instructions, but does not want to track where each chat currently ends.

Claude's Messages API allows both prompt caching styles in one request. An explicit breakpoint, a `cache_control` on the system text block, caches the system prompt. The top-level `cache_control` turns on automatic caching, which keeps its own breakpoint on the last cacheable block as the conversation grows:

```json
{
  "model": "claude-opus-5-6",
  "max_tokens": 1024,
  "cache_control": { "type": "ephemeral" },
  "system": [
    {
      "type": "text",
      "text": "You are a helpful assistant.",
      "cache_control": { "type": "ephemeral" }
    }
  ],
  "messages": [{ "role": "user", "content": "What are the key terms?" }]
}
```

This uses 2 of the 4 breakpoint slots. Minimum token thresholds still apply, and Amazon Bedrock (`bedrock-runtime`) rejects the top-level field with a 400 error.